`BetaCloudConfigParams` is the middle layer when the Anthropic Rust SDK builds a limited-network cloud environment for Claude Managed Agents (beta). It receives a `BetaLimitedNetworkParams` value through `.networking(...)` and is itself handed to `EnvironmentCreateParams` through `.config(...)`. All three types come from `anthropic::types::beta::environments`.

```rust
use anthropic::types::beta::environments::{
    BetaCloudConfigParams, BetaLimitedNetworkParams, EnvironmentCreateParams,
};

let network = BetaLimitedNetworkParams::new();
let params = EnvironmentCreateParams::new("my-dev-env")
    .config(BetaCloudConfigParams::new().networking(network));
```